A data manager in a neurodegeneration consortium, Kwame fields two requests over and over. New collaborators ask what relevant datasets exist on Synapse, and his own investigators ask what exactly their project holds. He answers both by clicking through pages and maintaining a spreadsheet that is usually out of date.

The Synapse.org connector in Claude for Life Sciences handles both requests. It links Claude directly to Synapse, so researchers can ask in natural language to discover biomedical data across all of Synapse and to see the structure of projects. That serves the newcomers who want to know what is out there and how it is organized.

The second request carries a condition. Retrieving information on data assets is for authorized users, so Kwame's investigators get details about their own assets when they hold that authorization.